`/memories` is the memory root in the Claude API memory tool, the directory under which Claude keeps its memory files. The tool description tells Claude that it cannot delete or rename this directory itself. A client-side handler should enforce the same limit with two checks: reject any `delete` whose `path` is the memory root, and reject any `rename` whose `old_path` is the memory root.